Attaching the bucket and switching off Anthropic Human Review belong together in one request when you script the move of an existing Claude Platform workspace to Enterprise Frontier Safeguards (EFS). The request goes to the Admin API and gives one identical bucket for both storage fields. C# and Go call those fields `SafeguardsStorage` and `TranscriptsStorage`, while Java and PHP call them `safeguardsStorage` and `transcriptsStorage`. The base names are `safeguards_storage` and `transcripts_storage`.